One user's activity on one day is reported product by product in the Claude platform's organization Analytics API. For Claude Design, the metrics come in `AnalyticsDesignMetrics`, and for Cowork they come in `AnalyticsCoworkMetrics`. Claude Code has two objects: Claude Code activity metrics are in `AnalyticsClaudeCodeMetrics`, while core Claude Code activity metrics are in `AnalyticsCoreCodeMetrics`. Activity in Claude.ai is described by the object named `AnalyticsChatMetrics`.